The `Stop` hook in the Claude Agent SDK for Python fires after a response completes, but it does not rewrite the output. For that reason the OpenAI Agents SDK's `@output_guardrail`, which validates an agent's final answer, has no clean hook equivalent. The replacement is a plain function applied to `ResultMessage.result`, such as this check for an expense agent. Its stem match is intentionally permissive for a demo and should be tightened for production.

```python
def has_decision_check(result: str) -> tuple[bool, str | None]:
    if re.search(r"\b(approv|flag|review)", result, re.IGNORECASE):
        return True, None
    return False, "I couldn't reach a clear approve/flag decision. Please resubmit."
```